An acceptance rate of 82.6% for AI translation suggestions is one of the headline numbers in a customer case study on claude.com. The model that produced those suggestions was Claude 3.5 Sonnet, which the case study says outperformed other frontier models. The company reporting the figure is Lokalise, whose localization platform helps global software teams publish content in multiple languages.